**Decision guide: which Zoom AI Companion feature fits the problem**

Zoom, which calls itself an AI-first work platform, offers an AI assistant named Zoom AI Companion. The assistant runs on Anthropic's Claude and other third-party models, a combination Zoom terms its "federated approach." Anthropic's case study on Zoom, published under the Claude Platform, ties several features to specific meeting problems.

**If you missed part of a meeting, use In-Meeting Questions.** You ask AI Companion about what you missed, for example "Was my name mentioned?" or "What were the key points just discussed?" The case study says the feature helps combat the fatigue and distraction often associated with back-to-back meetings.

**If follow-up work piles up after meetings, use Zoom Docs.** Claude helps convert meeting content into actionable collaborative documents, wikis and plans. This streamlines post-meeting follow-ups and documentation, and the case study links it to the shortage of time between meetings to complete tasks.

**If an upcoming meeting needs structure, use Meeting Prep.** Claude analyzes previous communications to help draft agendas and pose questions for future meetings. The case study says this improves meeting productivity and could potentially reduce the overall time spent in meetings.